The model catalog in Microsoft Foundry is where you search for a Claude model to deploy. With the new portal layout, open it by selecting **Discover** in the upper-right navigation and **Models** in the left pane. Each Claude model appears there once, however many hosting options it supports. The choice between Hosted on Azure and Hosted on Anthropic comes later, through the **Model version** setting in the deployment configuration.